Estimating effort for a sprint, a developer at a meal-kit company wonders how much work it is to grant Anthropic access to a new bucket. The company's Claude support agent will use customer-owned storage on Amazon S3, part of Enterprise Frontier Safeguards (EFS, in beta), where access goes through seven IAM roles.

The estimate depends on the option chosen in the **Create in AWS** step of the Claude Console's **Connect storage** dialog. With **CloudFormation**, deploying the stack that creates the bucket and its KMS key also creates all the roles. With **Terraform**, the apply does the same. Neither leaves anything further to run for roles.

**Your own tooling** needs a real task. That option lists role ARNs, and the developer creates one role per ARN, named exactly as the ARN names it.